# Design note: slow work in an MCP App's app tools

**Context.** Our MCP App shows a report in Claude. We want Claude to rebuild the report through app tools, which are tools registered in a view (one rendered instance of the app's UI) that let Claude change what is displayed. A rebuild sometimes takes more than a minute.

**Constraint: time.** An app tool must respond within 45 seconds, and the time the user spends on approval isn't counted. Past that, Claude receives an error result stating that the view didn't respond and that the action might have happened.

**Decision: two tools.** `start_rebuild` starts the work and returns immediately. A second tool, `get_rebuild_status`, reports the outcome.

**Constraint: result size.** Result text is capped at 100,000 characters. A longer result reaches Claude as its first 100,000 characters plus a line saying that the rest was removed, and `structuredContent` over the limit can be dropped entirely. The status tool therefore returns a short text summary and leaves the full report on screen.

**Decision: how failures are reported.** A tool signals failure by returning `isError: true` or by throwing an error. Claude then receives an error result, which might omit our message. We use that path for failures that Claude can't fix. When a different input would succeed, such as a narrower date range, the tool returns a normal result that says what to change.

**Constraint: two views.** One conversation can contain two views of our app, and each call from Claude reaches just one of them. Both tools are written to change only the state of the view they run in. A view that loads again starts from our HTML, so anything we need to keep, including the rebuild outcome, is stored on our server.